`catalysts`, the slash command for viewing or updating the catalyst calendar in the equity-research plugin of Anthropic's anthropics/financial-services repository, accepts an optional timeframe argument. Its front matter shows the expected input with an example:

```yaml
argument-hint: "[timeframe, e.g. 'next 2 weeks']"
```

When a user supplies a timeframe, the command tells Claude to use it. If none is given, Claude is told to default to the next 2 weeks, the same window that the hint offers as its example.